L2 → Engineering is an escalation path in the customer-escalation skill of Anthropic's customer-support plugin (anthropics/knowledge-work-plugins repository). It runs from senior support, the L2 tier, to the engineering team for the relevant product area. The skill prescribes it for a confirmed bug, an infrastructure issue, a needed code change or a problem that requires system-level investigation. The escalation should contain full reproduction steps, environment details, logs or error messages, the business impact and the customer timeline.